At a podcast network, a nightly job hands a pile of episode transcripts to Claude for show notes. The developer set the job to raise an alarm after ten minutes without results, and it keeps paging him even though the notes turn up fine later.

His timeout doesn't match how the Claude Message Batches API works. This API processes Messages API requests asynchronously, and most batches complete within 1 hour. The maximum is 24 hours. Ten minutes of waiting says nothing about a failure.

A better design treats one hour as the common case and 24 hours as the upper bound when scheduling the publishing step. With the Anthropic Go SDK, the job keeps calling `client.Messages.Batches.Get` until the batch's `ProcessingStatus` equals `anthropic.MessageBatchProcessingStatusEnded`, and only then fetches the show notes.